# Design note: workspace enablement for Claude API federation rules

## Background

A federation rule (`federation_rule`) is an authorization rule that binds an external OIDC identity to Anthropic. After its match conditions pass on the verified JWT, it mints an OAuth access token for its target. That token covers exactly one workspace where the rule is enabled. A rule enabled for more than one workspace leaves the choice to the caller at exchange time, so each token stays single-workspace however wide the rule is.

## Option A: named workspaces

Supply `workspace_id` at creation, which is required unless the rule applies to all workspaces. Add further workspaces through the `/federation_rules/{federation_rule_id}/workspaces` sub-resource.

## Option B: the whole organization

Set `applies_to_all_workspaces` to true. The rule is then enabled for every workspace in the organization, future ones included. Exchange ignores `workspace_ids` in this mode, even when the list is non-empty.

## Membership

Under either option, enabling a rule does not replace workspace membership. Nothing checks membership when the rule is created, yet exchange is rejected if the target service account is not a member of the resolved workspace. The default workspace is the exception, since the account is implicitly a member there. With Option B, a workspace created later is enabled for the rule, but the account still needs membership before exchange succeeds in it.

## Older rules

In a returned `FederationRule`, `workspace_id` is a legacy single-workspace binding. Tooling should prefer `workspace_ids` and the sub-resource. Older rules that carry only the legacy binding may return an empty `workspace_ids`, and they do not enforce the membership check, which applies to rules enabled via `workspace_ids` or `applies_to_all_workspaces`.